Four tweaks went into a travel itinerary planner built on the Claude API: prompt caching, a different model, lower effort and a shorter prompt. Answers arrive sooner, but the developer cannot say which tweak earned its place.

A measured latency search, which weighs many changes on the project's eval, settles this near its end. The search picks two results: the fastest eligible setup at no more than today's cost per task, and the fastest within the cost limit. In the same eval passes as each result, every kept change is removed once, and caching is included. The planner's new model and effort level count as kept changes too, as would a changed thinking setting or fast mode. Removing one of those means setting it back to the value in the baseline, the current setup. Each removal gives that change's share of the gain.